**Seeing whether a templated legal reply was appropriate**

Some inquiries should not be answered from a template, for example those involving potential criminal liability or likely media attention. A reader of a generated reply can find out whether any such condition, called an escalation trigger, turned up. Either the output states that none was detected, or it names the triggers that were flagged and gives recommendations. That report appears under the heading "Escalation Check", below the response body, in the output of `/legal-response`, a skill in Anthropic's Legal Productivity Plugin for in-house legal teams.